A network engineer at a manufacturing plant looks after the SIP phones tied to the company's Zoom account. New staff need a phone turned on, some entries need corrections, and people who have left need theirs removed. He wants to automate all of it.

The SIP Phone tag of the Zoom Meetings API covers these jobs with four operations, according to the Meetings reference in the Zoom plugin for Claude:

```
GET    /sip_phones/phones            ListSIPPhonePhones
POST   /sip_phones/phones            EnableSIPPhonePhones
PATCH  /sip_phones/phones/{phoneId}  UpdateSIPPhonePhones
DELETE /sip_phones/phones/{phoneId}  deleteSIPPhonePhones
```

GET lists SIP phones and POST enables one. PATCH updates and DELETE deletes the single phone named by `{phoneId}`. The words on the right are operation IDs, and the delete ID begins with a lowercase letter while the other three are capitalized. The base URL is `https://api.zoom.us/v2`.